The message object that the Claude Messages API returns has `type` set to `"message"` and `role` set to `"assistant"`. Alongside them are `id`, `model`, `stop_reason` and `stop_sequence`. The reply itself is in `content`, an array of blocks, and `usage` reports `input_tokens` and `output_tokens`. This example came from `claude-opus-5-6`:

```json
{
  "id": "msg_01XFDUDYJgAACzvnptvVoYEL",
  "type": "message",
  "role": "assistant",
  "content": [{"type": "text", "text": "Hello!"}],
  "model": "claude-opus-5-6",
  "stop_reason": "end_turn",
  "stop_sequence": null,
  "usage": {"input_tokens": 12, "output_tokens": 6}
}
```